Jonas has agreed with every finding in Claude's review of a counterparty's NDA. Now he's copying fallback clauses out of the chat and pasting them into the Word file one at a time, because the other side expects the edits back as tracked changes.

Claude for Word fits this step, since it works inside the document that's open. Jonas opens the counterparty's draft in Word and asks Claude for the edits there. In tracked changes mode, every edit appears as a revision, and he accepts or rejects each one in Word's native review pane.

The order matters for the workflow: the review comes first, and the redline in Word follows once he agrees with the findings. The resulting file is what goes back to the counterparty.